**I tried typing `@agent-` by hand in Claude Code, and the dropdown only suggests files, no agents. Did I get the syntax wrong, or am I stuck using the picker?**

Your syntax is fine, and the picker is optional. While you type a subagent mention in this manual form, the typeahead shows file matches instead of agents. The agent mention still resolves once you submit the message.

For a local subagent, write `@agent-<name>`:

```text
@agent-code-reviewer
```

For a subagent that comes from a plugin, follow `@agent-` with the scoped name, meaning the plugin name, a colon and the agent name:

```text
@agent-my-plugin:code-reviewer
```

Either form is an @-mention, which tells Claude to run that subagent for one task.